**Does `ant apply` push changes the moment I hit enter?**

*I've been putting off trying it because I assumed it fires everything at the Claude API immediately. I'd like to see which workspace it's aimed at first.*

In an interactive terminal it stops and asks. `ant apply` (`ant` CLI 1.30.0 or later) first prints a plan listing the credentials, host, organization, and workspace, followed by the action planned for each file, such as `create`. It then waits at this prompt:

```text
Apply these changes? (y)es / (n)o / (d)etails
```

Type `d` to look closer before deciding. For a new resource, the details are its fields. For an update, you get a field-by-field diff. Answer `y` to go ahead or `n` to decline.